**How to set up meeting creation and webhook intake for a Zoom integration**

These steps follow "Meeting + Webhooks + OAuth Refresh Orchestration", a guide in the partner-built Zoom plugin for Claude (repository anthropics/knowledge-work-plugins). They cover the setup details that the guide calls out for a Server-to-Server OAuth app with an Express webhook receiver.

**1. Name the host explicitly.** When a meeting is created with Server-to-Server OAuth, pass a specific host `userId` or email and do not rely on `me`. The guide's `createMeeting(tokenBroker, userId, payload)` function takes the host as a parameter and places it in the URL:

```ts
fetch(`https://api.zoom.us/v2/users/${encodeURIComponent(userId)}/meetings`, {
  method: 'POST',
  headers: {
    Authorization: `Bearer ${token}`,
    'Content-Type': 'application/json',
  },
  body: JSON.stringify(payload),
});
```

**2. Keep the raw request body.** In Express, capture the raw body in `express.json({ verify })` and use it when checking the webhook signature. The guide's verifier reads that value as `rawBody` and builds the signed message from it:

```ts
export function verifyZoomSignature(req: Request, secret: string): boolean {
  const ts = String(req.headers['x-zm-request-timestamp'] || '');
  const sig = String(req.headers['x-zm-signature'] || '');
  const rawBody = (req as any).rawBody || JSON.stringify(req.body);
  const msg = `v0:${ts}:${rawBody}`;
  const expected = `v0=${crypto.createHmac('sha256', secret).update(msg).digest('hex')}`;
  return sig === expected;
}
```

The function falls back to `JSON.stringify(req.body)` when `rawBody` is missing, but the guide's instruction is to capture the raw body and verify against it.

**3. Guard against duplicate updates.** Once a verified event has been enqueued, the worker that updates meeting state should apply an idempotency key, meaning a value used to recognize work already done. Its stated purpose is to avoid duplicate state updates. In the guide's flow, the meeting is persisted along with such a key right after the create call and before Zoom's webhooks reach the ingress.